**Our security team says they can't see what Cowork is executing on my laptop, even though we have endpoint protection installed. Why not?**

Claude Cowork, when it runs on a user's computer, executes shell commands and code in an isolated virtual machine (VM). This is true whether Cowork is used on its own or through the unified Claude experience that combines chat and Cowork. The endpoint detection and response (EDR) sensor on the host computer has no view into that VM.

IT and security admins can close the gap by running the EDR sensor inside the VM, so its activity shows up in the console your security team already uses. The option is in beta for Team and Enterprise plans on Claude Desktop.